An append-only backend used as a Claude Agent SDK `SessionStore` does not need to support removal: if the removal method is missing, `deleteSession({ sessionStore })` simply does nothing. A backend that does support removal has two duties when given the main key, the one without a `subpath`. Every subkey belonging to the session must go with it, and the session's summary entry must be dropped so `listSessionSummaries` stops reporting it. The optional method carrying these duties is `delete`, declared in Python as:

```python
async def delete(self, key: SessionKey) -> None: ...
```